A game developer has been shut out of the anthropics/claude-code-playground community for a fixed period after sustained inappropriate behavior, and he considers privately writing to the person who enforced it. The Code of Conduct of this GitHub repository, maintained by the Anthropic DevRel team, calls his situation a Temporary Ban, level 3 of its Community Impact Guidelines. It applies to a serious violation of community standards, including sustained inappropriate behavior. The consequence is a ban from any sort of interaction or public communication with the community for a specified period of time. During that period, no public or private interaction with the people involved is allowed, including unsolicited interaction with those enforcing the Code of Conduct. His uninvited message would break those terms, and violating them may lead to a permanent ban.